`enable_analysis` is a setting, off by default, of the merchant agent in anthropics/commerce-agents. Turning it on registers `run_analysis`, a `DelegateExtension` built by `build_analysis_delegate` in `merchant_agent_runtime/analysis.py`. The delegate has a submit tool, a progress tool and the `ANALYSIS_READ_TOOLS` (`merchant_agent/analysis.py`). It also gets a query tool when the backend implements `MerchantBackend.execute_analysis_query`, and `analysis_sql_only` then leaves the per-series reads off. The delegate holds no staging tool. Its result is recorded in `seen_analyses` and rendered as its own metrics card.